**The meanings of `null` in a Claude Tag reply mode**

In the Claude Tag API (beta, header `experimental-claude-tag-2026-10-21`, for Claude Enterprise organizations only), `reply_mode` controls how Claude takes part in a Slack channel. A JSON `null` in this field means one thing in a response and another in a request, and it also depends on whether the object is a channel or a workspace.

Three properties set `reply_mode` apart from the other five settings. A channel is the only level that stores it. A stored mode can't be cleared. People change it too, because a mode chosen in Slack or claude.ai replaces the stored one.

*On a workspace*, `null` is permanent: the workspace's JSON always shows it. A request that sends `null` to a workspace changes nothing, and a request that sends any other value gets a `400`.

*In a channel's response*, `null` says only that no mode is stored, and a read with `include_inherited` set to `true` reports the source as `default`. Claude isn't necessarily in `automatic` mode. Someone may have picked a mode in Slack that wasn't stored, for example before the channel was set up. That choice still applies, and a later read can show it where `null` was.

*In a request to a channel*, `null` is never a reset. It changes nothing when the channel stores no mode, and it returns `400` when the channel stores one. To bring back Claude's default behavior, name the default in the update body:

```json
{"settings": {"reply_mode": {"type": "automatic"}}}
```

Under `automatic`, Claude reads the channel and replies when it can help, and it can stop reading a quiet or busy channel on its own.